Delays, stays, injunctions, rescission proposals, vacatur and amendments are the six developments to look for once a warning sign casts doubt on whether a rule is still in force. Three places are named for the check: the Federal Register docket, a research MCP, and web search where that is enabled. Work on the policy redraft goes ahead if the check confirms the rule is in force. Claude receives this instruction from the policy-redraft skill of the regulatory-legal plugin, part of Anthropic's claude-for-legal repository.